**Q: My marketplace entry uses a `command` source. Does it refresh on the normal auto-update schedule?**

It has its own schedule. With a `command` source, a command prints the plugin's directory, and that directory reflects the tool's state at the moment the command ran. Claude Code therefore doesn't wait for the auto-update pass and runs the command again at these times:

- Each time you install or update the plugin.
- Once per session, in the background shortly after the session starts, for every enabled command-sourced plugin.
- At startup or on `/reload-plugins`, when an enabled plugin's installed version is missing from the plugin cache.

Setting `CLAUDE_CODE_DISABLE_NONESSENTIAL_TRAFFIC` skips the second and third of these.